Filmmakers send a festival's submission portal their press kits as PDFs. The developer knows which Python library she wants `claude-sonnet-5-6` to use for pulling out text, and she has longer notes on form filling that seldom apply, but she is unsure how to write this down.

An Agent Skill's `SKILL.md` body, the instructions below its YAML frontmatter, can look like this:

````markdown
# PDF Processing

## Quick start

Use pdfplumber to extract text from PDFs:

```python
import pdfplumber

with pdfplumber.open("document.pdf") as pdf:
    text = pdf.pages[0].extract_text()
```

For advanced form filling, see [FORMS.md](FORMS.md).
````

The title names the job, and the quick start shows the common case: opening a file with `pdfplumber.open` and extracting the first page's text. The Markdown link sends advanced form filling to a separate bundled file, `FORMS.md`. Claude reads the body once a request matches the Skill's description, and opens `FORMS.md` only when the task needs it.